**`type`, `skill_id` and `version` in an Agent Skill entry**

`type`, `skill_id` and `version` are the fields that describe one Agent Skill in the `container.skills` list of a Claude Messages API request. Agent Skills add specialized expertise to Claude, such as creating presentations. A Python entry looks like this:

```python
{"type": "anthropic", "skill_id": "pptx", "version": "latest"}
```

- `type: "anthropic"` indicates that the Skill is managed by Anthropic.
- `skill_id` holds the Skill identifier, and `"pptx"` identifies the PowerPoint Skill.
- `version: "latest"` sets the Skill version to the one published most recently.